**The `Local Storage` folder in a Windows Claude Office add-in export**

`Local Storage` is the one folder in a Windows export of Claude Office add-in data that is not Claude-only. The export, made by `scripts/export-addin-data.ps1` in Anthropic's `claude-for-msft-365-install` plugin, is grouped by signed-in Office account and then by website, with this folder beside the website folders. On Windows, localStorage is a single LevelDB database per profile, shared by every origin, so it cannot be filtered to one add-in and is copied whole. Its size is printed on every run, including the argument-less preview. If a data policy forbids it, delete it from the export.